**Taking the conversation back from a slow helper**

Kofi, a mobile developer, told Claude Code to run his test helper and hold for the outcome. Several minutes later the tests are still going, and he has an unrelated question about a layout file. He does not want to sit there until the run ends.

The helper is a subagent, an assistant to which Claude delegates a task, and Claude is waiting on it. Claude Code lets Kofi keep working while that happens. In the terminal he presses **Ctrl+B**, and in VS Code he clicks **Run in background**.

One setting removes the shortcut. If the `CLAUDE_CODE_DISABLE_BACKGROUND_TASKS` environment variable is set to `1`, **Ctrl+B** doesn't move anything to the background, and Claude waits for subagents to finish before it continues.